An event-ticketing company is choosing where to host the Claude calls behind its venue concierge chat. One requirement on the lead developer's list is that a declined question be passed to another model without the app sending a second request.

The matching feature is server-side fallback, which retries a refused request on another model inside the same API call. It is offered on two platforms:

- the Claude API, in beta
- Claude Models on Google Cloud (Anthropic managed), in beta

Either choice meets the requirement, and the team should note the beta status in both cases. The feature's beta header is `server-side-fallback-2026-07-01`. The model has to be a supported one too, for example `claude-sonnet-5-5` or `claude-opus-5-6`. The concierge must still handle a stop reason of `refusal`, which means that no model answered.